**A missed bug hurts us more than a noisy review. How do I push Claude Opus 4.8 toward reporting more?**

Tell it that coverage is the goal and that filtering comes later. This prompt language is recommended for high recall, meaning fewer real bugs dropped:

```text
Report every issue you find, including ones you are uncertain about or consider low-severity. Do not filter for importance or confidence at this stage - a separate verification step will do that. Your goal here is coverage: it is better to surface a finding that later gets filtered out than to silently drop a real bug. For each finding, include your confidence level and an estimated severity so a downstream filter can rank them.
```

The confidence and severity labels let you sort or trim the longer list afterward.